A monthly spend limit placed on the default workspace of a Claude Platform organization is not a complete cap. It might not count or stop these kinds of usage in that workspace:

- Claude Console usage, such as playground
- Claude Managed Agents sessions
- Claude Code or Claude Desktop usage, when a member signs in with a Claude Console account and uses the default workspace

The organization's spend limit applies to all of this usage.